**Showing progress in Telegram with the Claude Code plugin**

While the assistant prepares an answer, Telegram displays "botname is typing…", because the Claude Code Telegram plugin starts the typing indicator automatically on every inbound message. For a progress update, the bot can post "working…" and later replace it with the result using `edit_message`, a tool limited to messages the bot itself sent earlier. To put an emoji on a message by its ID, the plugin offers `react`, which is restricted to Telegram's fixed emoji whitelist.